**Q: I feed user messages into a running Claude Agent SDK session with streaming input. If one is waiting in the queue right when the agent hits the turn limit, is it lost or squeezed in at the end?**

Neither. With streaming input, a message that is still queued when a turn ends at the max-turns limit (`max_turns` in Python, `maxTurns` in TypeScript) stays in the queue. Claude Code doesn't add it to that turn's last model call.

Instead, Claude Code starts a new turn for the message, and the max-turns count starts over for that turn. The spending cap works differently, because the budget total keeps accumulating across messages rather than restarting.